**Setting a value that a list-only tag key doesn't accept**

Some tag keys in Claude's project tags (beta) accept nothing but the values on their own list. A value can fail that test in two ways: it was never added, in which case you add it, or it was archived, in which case an owner has to restore it. Either way the value isn't active, and the Admin API responds with `400` and the code `tag_value_not_on_list`.